Creating a Claude Platform workspace and filling it with Managed Agents resources takes two Terraform configurations. Sign-in happens ahead of planning in the beta Anthropic provider, and the workspace follows from the credential, so a single apply cannot do both jobs. The first configuration makes the workspace, and the second authenticates with a credential for it. As a guard against a credential that acts elsewhere, the second provider block names the workspace in `workspace_id`, which halts the provider on a mismatch.